A chat app for a bicycle tour company trims stored history to plain text and ordinary tool calls. After adding catalog lookup for Claude's tools, the developer sees an unfamiliar nested block and is about to strip it.

It should stay. With the Claude API's tool search tool, on Claude 4.5 and later models, that block carries the search results:

```json
{
  "type": "tool_search_tool_result",
  "tool_use_id": "srvtoolu_01ABC123",
  "content": {
    "type": "tool_search_tool_search_result",
    "tool_references": [{ "type": "tool_reference", "tool_name": "get_weather" }]
  }
}
```

The `tool_use_id` matches the `srvtoolu_...` ID of the `server_tool_use` block, Claude's search call. Inside `content`, a `tool_search_tool_search_result` object lists the discovered tools in `tool_references`.

This block belongs in the message history exactly as received. The API expands those references throughout the history, which lets Claude reuse `get_weather` in later turns without searching again.